**Calling Create Skill with curl on the Claude API**

Create Skill, the Claude API's beta endpoint at `https://api.anthropic.com/v1/skills`, can be called from the shell with curl. The command sets the content type to multipart form-data, sends `anthropic-version: 2026-10-21`, authenticates with a bearer token taken from `$ANTHROPIC_API_KEY`, and attaches a file under `files[]`. The upload must include a `SKILL.md` at the root of the Skill's single top-level directory.

```bash
curl https://api.anthropic.com/v1/skills \
    -H 'Content-Type: multipart/form-data' \
    -H 'anthropic-version: 2026-10-21' \
    -H "Authorization: Bearer $ANTHROPIC_API_KEY" \
    -F 'files[]=@/path/to/file'
```